Revising a scientific figure without losing earlier versions, and producing a methods section grounded in an artifact's provenance bundle (its record of origin), are two publication-stage needs that Anthropic addresses in one product. Figure changes are requested in plain language, a process described as surgical iteration, with each version kept. The product is Claude Science, whose product guide lists both tasks under "Polish and publish."